A librarian who codes on weekends is building a reading-list recommender for a county library system. When she learns that her Claude API organization has usage ceilings, she wonders whether she did something wrong at signup.

She did not. Anthropic limits how much an organization can use the Claude API for two reasons: to mitigate misuse and to manage capacity. The limits are designed to prevent API abuse while keeping their impact on common customer usage patterns as small as possible.

The ceilings come in two kinds. Spend limits cap the monthly cost, and rate limits cap the number of requests over a period of time. She can see her organization's usage tier and its current limits on the Rate limits page in the Claude Console, at `platform.claude.com/spending/rate-limits`.